Letting skilled agents concentrate on hard cases while every routine reply sounds like the same company is a common goal in support. Claude contributes to each half: it works efficiently through many similar questions, and it can be instructed to convey a brand's tone and values the same way each time, even though human communication styles might differ. Anthropic's customer support agent guide files these under high volume of repetitive queries and consistent brand voice.